**Q: I can describe what broke in my MCP tool easily enough, but I get stuck on what to tell Claude to do about it. Any rule of thumb?**

Ask yourself who can fix the problem. Anthropic's guide to writing tools recommends error messages that give Claude a specific next step, and that question points to the step. Three answers are common, shown here for a meeting-room booking server:

- **Claude.** It passed the hour 2 where the tool expects 14, so explain the 24-hour clock.
- **The person using Claude.** The office is closed on the requested day, so have Claude ask for another day.
- **Neither.** The booking API is down, so have Claude tell the person to try again later.